**Creating an organization webhook endpoint in Go, and the type that comes back**

A freshly created organization webhook endpoint comes back from the Anthropic Go SDK as `*anthropic.BetaNewOrganizationWebhookEndpoint`, with `New` in the type name. An endpoint that is fetched with `Get` or changed with `Update` has another type, `*anthropic.BetaOrganizationWebhookEndpoint`. Creation is the request POST /v1/organizations/webhooks, and the beta method that issues it is `client.Beta.Organization.Webhooks.New`.

```go
var params anthropic.BetaOrganizationWebhookNewParams
created, err := client.Beta.Organization.Webhooks.New(ctx, params)
// created: *anthropic.BetaNewOrganizationWebhookEndpoint
```

The empty `params` variable stands in for the real request values.